Mei, a backend engineer at a recruiting firm, has been asked to prototype an automated attendee for interview calls on Zoom. She wants to know which platform to start on, whether the attendee must show up in the participant list, and where working examples live.

The meeting-bots guide in the partner-built Zoom plugin for Claude names the Meeting SDK for Linux as recommended for bots, since Linux runs headless and server-side. Such a bot joins as a visible participant. When a visible bot is unwanted, the guide points to Real-time Media Streams (RTMS) as the alternative for invisible bots. It lists two Zoom samples: the modern headless sample at https://github.com/zoom/meetingsdk-headless-linux-sample and the traditional raw recording sample at https://github.com/zoom/meetingsdk-linux-raw-recording-sample. RTMS is documented at https://developers.zoom.us/docs/rtms/.